**Empty arguments and values that Claude picks**

An MCP App opened from Claude's Artifacts page starts without any user request, so its tool may receive `{}` as arguments and should still display something useful. It may also receive a filled-in optional input whose value was selected by Claude, which means the app shouldn't read that value as the user's own decision. These two points are the argument rules for a global entry point tool: make all inputs optional, and don't take a supplied value as evidence of what the person wanted.